**Q: Am I right that the routing design in Anthropic's finance agent guide splits support among several specialized Claude agents?**

Yes. For intelligent routing and resolution, Anthropic's financial services guide to building autonomous AI agents describes specialized Claude agents that each handle a different service area, including account inquiries, disputes and loan applications. Amazon Connect routes customers to the right agent immediately.

Context is assembled before the conversation begins. The system analyzes a customer's previous interactions, account status and real-time sentiment to provide it. The guide says this design reduces support resolution times by understanding what the customer intends from first contact.